To know which change moved a Claude API application's pass rate or cost per task, and to undo it without disturbing other work, each change needs to be separable. Measurement follows the same logic: after a change, re-run the eval for the class of traffic it touches and look at both numbers at once. The reference point moves forward as changes are kept, so the third lever is judged against the configuration last kept, while the starting baseline serves the first lever alone. The practice is called one lever per diff.